The platform team behind a recipe-planning app wants its AWS KMS key usable by only the "production" workspace in its Anthropic organization. A developer starts drafting the key policy and wonders what value to write for the workspace.

For customer-managed encryption keys (CMEK) on Claude Platform, the optional policy condition that limits a key to certain workspaces identifies each one by its compartment ID. The value goes into the key policy's `AllowAnthropicCMEKCrypto` statement, in this part of the `Condition` block:

```json
"StringEqualsIfExists": {
  "kms:EncryptionContext:anthropic:compartment_uuid": ["<COMPARTMENT_UUID>"]
}
```

The developer replaces `<COMPARTMENT_UUID>` with the production workspace's compartment ID. That ID appears on the Data retention page of the Claude Console under **Encryption key**, and the Get Workspace endpoint returns it as `compartment_id`.